Andre has written MCP configurations before, so when he added Go code navigation to his Claude Code plugin he started by wrapping the entry in an outer key, the way `mcpServers` wraps entries in `.mcp.json`.

The `.lsp.json` file, which declares a plugin's LSP (language) servers at the plugin root, uses no such wrapper. Server names sit at the top level and point straight at their configuration:

```json
{
  "gopls": {
    "command": "gopls",
    "args": ["serve"],
    "extensionToLanguage": {
      ".go": "go"
    }
  }
}
```

`command` holds the name of the binary, and its arguments go separately in `args`. `extensionToLanguage` must contain one extension or more, and every extension has to begin with a dot, so Andre writes `.go` with the leading `.` included.